A Claude API request can fail even though the chosen model is reported as supporting the feature. The cause may be an effort level that isn't allowed with a thinking setting, an organization setting such as disabled web search, or HIPAA readiness in the case of async tools. So `supported: true` falls short of a guarantee for thinking types, server tools and async tools. These flags sit in the Models API's per-model `capabilities` object, which holds `async_tools`, `server_tools`, `thinking.types.between_tools` and `thinking.types.disabled`, along with a separate top-level `code_execution` check.